# Decision guide: validate a marketplace archive or upload a plugin archive?

The Plugins API for Claude Enterprise organizations accepts ZIP files in two places, with different purposes and rules.

| | `validate_archive` | Create a plugin or version |
| --- | --- | --- |
| Purpose | Preview a marketplace synchronization; nothing is stored | Publish plugin files |
| Input | One `archive` file part in `multipart/form-data` | Individual files, or one archive named `.zip` or `.plugin` |
| Size | 32 MB | 200 MB body, 200 MB uncompressed, 5,000 files |
| Body too large | `413` | `413`, type `request_too_large` |

**Choose `POST /v1/organizations/plugin_marketplaces/validate_archive`** to test a marketplace directory, for instance from a private repository. It returns `400` for a body that isn't multipart, an `archive` part that is absent, repeated or lacks a file name, or any extra form field. The 32 MB cap applies to the part and to the declared body length. Above it, trim the archive or validate the repository by URL.

The result has limits. Validation repeats only a synchronization's opening content checks and skips the content scan, so an error-free plugin can still fail or be skipped later. With content scanning on, files the scan can't check cause an update to be skipped if the synchronization finds the problem, leaving the served version unchanged. A plugin new to the marketplace is stored instead, with an `errored` scan that withholds it from members.

**Choose an upload** to publish from your own pipeline. An archive may have one wrapping folder, must use DEFLATE or STORE, and can't be encrypted or hold symbolic links. Files ending in `.zip` inside it are refused, while `.mcpb` and `.dxt` MCP server packages are allowed. Anthropic can raise the 5,000-file limit.

A single marketplace holds up to 1,000 plugins, including ones the API does not list, and Anthropic can raise that number.